**Continuing a saved session when the device doesn't go straight to Amazon Bedrock**

Noah, a backend developer, has been pasting summaries of old conversations into each new SSH remote session in Claude Desktop, because he can't find a way to reopen the Claude Code sessions saved on his company's server. His device doesn't send requests straight to Amazon Bedrock.

That explains the gap. The `/resume` slash command, which lists a host's saved sessions, depends on the device sending requests straight to Amazon Bedrock, so it is missing from Noah's slash menu. He can still continue his work by opening a terminal on the host and running:

```bash
claude --resume
```

On a device that does send requests straight to Amazon Bedrock, a missing `/resume` points elsewhere: to the Claude Desktop version or, before 18.19841.0, to a session in which a message was already sent.